# Timeline of a Zoom Meeting SDK Web Session: What Belongs at Each Stage

Many problems with the Zoom Meeting SDK for Web come from doing something at the wrong moment. This timeline arranges advice from the troubleshooting guide in the partner-built Zoom plugin, part of Anthropic's `anthropics/knowledge-work-plugins` repository.

**At build time.** A large bundle slows joining, so split the code and lazy load the SDK. Against network latency, use the China CDN for China users or self-host assets with `assetPath`.

**Before the user clicks join.** Call `ZoomMtg.preLoadWasm()` and `ZoomMtg.prepareWebSDK()` early; skipping the WebAssembly preload is a listed cause of slow join time.

**When a React component mounts.** Apps that use `ZoomMtgEmbedded.createClient()` should call it once, inside `useEffect` with an empty dependency array, and keep the result in a `useRef` that is filled only if empty. Calling it in the component body builds a fresh client on every render and leaks memory.

**Around init.** Register `ZoomMtg.inMeetingServiceListener` callbacks either before or after init, making sure the SDK is ready; registering too late leaves them silent. Spell names exactly, since they are case-sensitive: `'onUserJoin'` is right, and `'OnUserJoin'` or `'on-user-join'` is wrong. This is also the moment to request automatic cleanup:

```javascript
ZoomMtg.init({
  leaveOnPageUnload: true,  // Auto cleanup
});
```

**After join succeeds.** Expect events only once the `success` callback of `ZoomMtg.join()` has run.

**On unmount.** Clean up and remove event listeners. Neglecting either, like running multiple SDK instances, makes browser memory grow over time.